**What follows Claude Code's one-minute notice when nobody acts**

`Background sessions still running will stop in about a minute. Run 'claude agents' to keep them.` is the notice that Claude Code agent view (research preview) prints on exit when no supervisor, the background service that hosts background sessions, is running. If the minute passes before a new supervisor starts, the sessions stop. Their saved conversations stay on disk. Attaching to a session, which opens its full conversation, or replying to it restarts that session from its saved conversation.